**Q: My Go project compiles cleanly against the Claude SDK v2. Does that mean the message-type migration is done?**

Two behaviors changed at run time, so review them before you ship.

The first concerns copies. `MessageParam` in v2 is a union holding pointers, so a copy points to the same message as the original. In v1, setting `duplicate.Content` changed only the copy; in v2, this changes both:

```go
duplicate := original
duplicate.OfUser.Content = blocks // original sees it too
```

The second concerns `mcp.ToMessage`. Version 1 copied whatever role it received into the message. Version 2 returns an `*mcp.UnsupportedValueError` for any role other than `user` or `assistant`, so your calling code should handle that error.